A dog groomer pays for Canva Pro and expects Claude to fill her branded layouts automatically when it builds her approved campaign. Her subscription level decides whether that is possible, which is why the canva-creator skill in Anthropic's small-business plugin confirms the Canva tier during its pre-flight check, before the posting calendar is built.

According to the skill, the Pro and Teams tiers have no autofill API, so they require manual template selection from the user's library. Canva Enterprise can autofill from brand templates. On Pro, then, the groomer's templates are selected manually from her own Canva library. The same would hold if she were on Teams, while a business on Enterprise could have its designs autofilled from brand templates.